A backend developer on the platform team starts Claude Code the way he always has, with no options, and his requests are refused. His sign-in through Claude apps gateway still works. The only recent change is that the company began billing Amazon Bedrock usage by team.

For that billing, the administrator gave each team its own model id and pinned the team's identity provider group to it with an `availableModels` list, which the gateway enforces on every request. A session started without a model option runs Claude Code's default model, and the gateway refuses it for developers in a pinned team. He needs to pass his team's id at startup:

```
claude --model platform-claude-opus-4-8
```

A colleague on the data team would use `data-claude-opus-4-8` instead. Administrators who set up these policies should tell each pinned team which id to use.